The access token that the Claude Office add-in sends as `Authorization: Bearer`, when the manifest sets `entra_scope` or `gateway_auth_source=entra`, is validated by the customer's backend against these values from the claude-for-msft-365-install plugin:

| Item | Expected |
|---|---|
| `iss` (issuer) | `https://login.microsoftonline.com/<tenant-id>/v2.0` |
| `aud` (audience) | the Application ID URI, `api://<app-guid>` |
| `scp` (scopes) | the exposed scope(s), space-separated |
| JWKS (signing keys) | `https://login.microsoftonline.com/<tenant-id>/discovery/v2.0/keys` |